A warehouse logistics team already has its own job scheduler, servers and inventory lookups. The developer adding an AI dispatcher wants to decide personally when the model is called, when a lookup runs and when the work stops. Ready-made orchestration would only get in the way of that design.

The Messages API is the fit, because it gives the most control of the three paths for building with Claude. On this path the developer writes the agent loop, meaning the code that repeatedly calls Claude and acts on its replies. The team also runs its own tools, such as the inventory lookups, and its own infrastructure. More control comes with more to build. The Claude Agent SDK would provide the loop and tool execution, and Claude Managed Agents would have Anthropic host them along with the runtime.